`TextEditorCodeExecutionToolResultErrorCode` is an enumerated type in the Claude Messages API that holds five error code strings. Its summary line in the reference shows `"invalid_tool_input"`, `"unavailable"` and `"too_many_requests"`, then "2 more". Written out in full, the values are:

```
"invalid_tool_input"
"unavailable"
"too_many_requests"
"execution_time_exceeded"
"file_not_found"
```